**GitHub-synced marketplaces: eligible repositories**

A GitHub-synced marketplace lets a Claude Team or Enterprise organization manage its plugins as code in a repository. After changes are pushed, a sync updates the marketplace, and that sync can be triggered manually or automatically. The repository may be hosted on github.com or on the organization's GitHub Enterprise host. For github.com there is a visibility rule: the repository must be private or internal, because public repos aren't allowed for organization marketplaces.